An engineer at a logistics company manages Claude's Slack configuration from scripts. She wants hand edits to stop, including those from the company's most senior administrator, who keeps adjusting things in the web interface.

Claude Tag read-only mode fits this goal. While the mode is on, claude.ai and Slack refuse a defined set of manual changes that people try to make to Claude Tag. A refused change is refused even for an organization owner, so seniority gives no way around the refusal while the mode stays on. The mode does not block everything: some manual changes remain allowed.

Her scripts use the Claude Tag API, which is in beta and uses the beta header `experimental-claude-tag-2026-10-21`. The API is available to Claude Enterprise organizations only, so her company must be one.